`BrowserToolset20260801` and `ComputerToolset20260801` are toolsets in the Claude Messages API. A toolset is a single `tools[]` entry that carries no `name` and declares a tool family: the browser family for the first, the computer family for the second. The model is served the family's tool, and any members disabled via `configs` are removed from that tool's schema.